The Colors section of the sidebar in the algorithmic-art skill's HTML artifact is optional. According to the skill, which is part of Anthropic's anthropics/skills repository, Claude should add it with color pickers if users should control the palette. Claude should skip it in two cases: when the art uses fixed colors, and when the art is monochrome.